A startup's lone backend developer wrote glue code that launches a second agent, copies over the first agent's model and tool settings, collects the critique and pastes it back into the drafting conversation. It breaks whenever she edits one configuration and forgets the other.

Outcomes in Claude Managed Agents (beta) handles this on the platform side. After each turn by the writer agent, the platform spins up a fresh, stateless grader with the same model and tools as the writer. It gives the grader the rubric, her written criteria for a finished deliverable, and lets it inspect the artifact. A writer on `claude-sonnet-5-5` with `web_fetch` thus gets a grader on that model with that tool.

The grader returns a verdict per criterion. If any criterion fails, its explanation goes straight back to the writer for the next revision, with no copying by her.